A markdown file is never the automatic format for the accountant packet in Anthropic's small-business plugin. What decides the format is the owner's saved choice, recorded as `Output preference` inside the `## Business context` block. Reading that value is a rule of the shared style guide at `../../shared/artifact-style.md`, and the `tax-prep` skill tells Claude to apply it whenever it hands over tax preparation materials.